**I assumed the Microsoft 365 connector sends our sign-in tokens through Anthropic's servers to fetch mail. Is that right?**

No. The Microsoft 365 connector for Claude Desktop in Claude for Government runs locally on every member's own machine. A member signs in with their own Microsoft account, and Claude Desktop then calls Microsoft Graph, the Microsoft API the connector uses to reach Microsoft 365 content, straight from that device. Both the Graph calls and the sign-in tokens travel only between the device and Microsoft, and no Anthropic service sits in that path.

Retrieved content is a separate matter. Once Claude reads an email or document into a conversation, that content is handled the same way as anything else the member sends to Claude.